Where should a developer begin when a long-running Claude conversation needs its context managed? For most use cases, the starting point is the approach that handles compaction on Anthropic's servers, called server-side compaction. It is also the route for cURL and CLI users, for Rust, and for the C#, Go, Java, PHP and Python (v1.0 and later) SDKs, none of which support `compaction_control`, the setting for client-side SDK compaction. Context editing, a beta feature that clears tool results or thinking blocks, is the choice when finer control over cleared content is needed.